**Promptable or non-promptable: scoring the answers**

The promptable and non-promptable labels on Claude Platform come from two questions about the end customer, meaning a customer of your own product. Can that person tell Claude what to do in their own words? Can they get back whatever they ask for? An offering that scores "yes" on both is promptable. A single "no," or two of them, makes it non-promptable, provided your product enforces the "no." The label matters when you offer end customers Enterprise Frontier Safeguards (EFS) or, on certain models, zero data retention (ZDR).